**We reach Claude through Microsoft Foundry, and a sister team uses Google Cloud. A colleague says task budgets exist only on Anthropic's first-party API. True?**

Your colleague is mistaken. Task budgets, which give Claude an advisory token allowance for a full agentic loop, are offered in beta on five platforms:

- Claude API
- Claude Platform on AWS
- Claude Models on Google Cloud (Anthropic managed)
- Claude Models on Google Cloud (Google managed)
- Microsoft Foundry

Both of your teams are covered. The status is beta on every one of these platforms, and the feature requires the beta header `task-budgets-2026-03-13`. In the Python SDK you pass it as `betas=["task-budgets-2026-03-13"]`. The model must also support the feature; `claude-opus-5-6` is one that does.